In its strategy gate, the tres-cost-basis skill of the TRES Finance plugin for Claude Code tells Claude to fetch the current cost basis strategy first:

```graphql
query GetCostBasisStrategyByDate {
  getCostBasisStrategyByDate {
    response {
      strategyPeriods {
        startDate
        endDate
        strategy
      }
      defaultStrategy
    }
  }
}
```

A valid `defaultStrategy` means the strategy is already set, so Claude informs the user and proceeds. If the query returns null or an error, Claude presents all available methods and asks the user to pick one. The choice is saved with the `updateCostBasisStrategyByDate` mutation, using an empty `strategyPeriods` array when the user wants just a single default.